**Q: I've never made a Discord bot before. Where do I begin if I want one for the Claude Code Discord plugin, and is there a setting people tend to miss?**

Start in the Discord Developer Portal at https://discord.com/developers/applications. Click **New Application** and name it, then open **Bot** in the sidebar and give the bot a username.

On that Bot page, scroll down to **Privileged Gateway Intents** and turn on **Message Content Intent**. Don't skip this one: without it, the bot receives messages whose content is empty.

Next, scroll up to **Token** on the same page and press **Reset Token** to generate the bot token. Copy it right away, since Discord shows it only once, and keep it for the later step where you hand it to the plugin.